# The List Skill Versions Endpoint in the Claude API (Beta)

The Claude API's beta endpoints include one for reading the versions of a skill. List Skill Versions is a `GET` request to `/v1/skills/{skill_id}/versions`. It covers one skill per call and delivers that skill's versions as a paginated list, meaning that the results may be split across several responses.

## Naming the skill

The only path parameter is `skill_id`, a string that uniquely identifies the skill. An ID can look like `skill_01JAbcdefghijklmnopqrstuvw`, but the format and length of IDs may change over time. An application should therefore store the ID and send it back unchanged, without relying on its prefix or character count.

## Reading the response

A successful response has two top-level fields. The `data` field is an array of `BetaSkillVersion` objects. The `next_page` field is either a string token for fetching more results or `null` when nothing remains. An example HTTP 200 body, with placeholder values in several fields, looks like this:

```json
{
  "data": [
    {
      "id": "id",
      "created_at": "2024-10-30T23:58:27.427722Z",
      "description": "description",
      "name": "name",
      "skill_id": "skill_01JAbcdefghijklmnopqrstuvw",
      "type": "skill_version"
    }
  ],
  "next_page": "next_page"
}
```

The version in this example carries six fields. It has its own `id`, separate from the `skill_id` of the skill. It also has a `created_at` timestamp, a `name`, a `description`, and a `type` whose value is `"skill_version"`.